"Where is the off switch?" asks a developer moving a travel-itinerary planner to Claude Fable 5. On an earlier Claude model, his code gave multi-city trips a fixed allowance of reasoning tokens and gave simple questions, such as a museum's neighborhood, none at all.

Claude Fable 5 works differently. It uses adaptive thinking, which is always on: the model itself decides how much to think about each request. The fixed allowance he remembers is extended thinking, the manual `budget_tokens` mode, and it belongs to earlier Claude models.

His control on Claude Fable 5 is the effort parameter, which steers adaptive thinking and defaults to `high` on the Claude API. The code that computed a `budget_tokens` value per trip can be retired, and the planner chooses an effort setting for each kind of request instead.